A standing responsibility in Claude Tag is a job that Claude is given once and keeps for the channel. For on-call work, someone sends the job and the runbook a single time, as a new message in the on-call channel. Claude saves the instruction for that channel and from then on investigates each paging alert that tags it, posting what broke, why and a proposed fix in the alert's thread.